Aisha builds the machine images for a data science group. Everyone works on Linux hosts, nothing is enrolled in device management, and she wants Claude Code policy baked in when an image is created.

File-based managed settings are the match. This delivery mechanism suits machines without MDM, Linux hosts, and images you build yourself. The policy is a `managed-settings.json` file in a system directory on each machine, which on Linux is `/etc/claude-code/managed-settings.json`.

Aisha adds a step to her image build that copies the file to that path. Claude Code reads it at startup and reloads it when a file changes. That differs from MDM or OS-level policy, which Claude Code checks every 30 minutes, and from server-managed settings, which it polls hourly. She confirms the result with `/status` inside Claude Code on one host.